# What Claude can read through the Google Drive connector

A connector gives Claude access to an outside service. When the Google Drive connector is turned on in a conversation, Claude has four ways to look at a user's Drive. It can search for files, list recent files, check a file's details along with who the file is shared with, and read a file's content. A request such as "What files have I worked on in the last week?" or "Find the design brief for the onboarding project and summarize the open decisions" draws on these abilities.

Reading covers more than Google's own formats. Claude can read these file types from Drive:

- Google Docs, Google Sheets, and Google Slides
- PDFs
- Word, Excel, and PowerPoint files
- OpenDocument text, spreadsheet, and presentation files
- PNG and JPEG images

One limit applies to every type on that list: when a file is very large, the content that reaches Claude can be incomplete.

Comments need a mention. A user who wants Claude to read the comments in a Google Doc, Sheet, or Slides file asks about them in the message, for example, "What do the comments on this slide deck ask me to change?"

The connector's subject is files. Someone who wants Claude to search email uses the separate Gmail connector, and someone who wants Claude to search a calendar uses the separate Google Calendar connector.